A record label tags its back catalog with dozens of workers started by an agent-written program. Afraid of missing an approval request, the developer opens a connection to every worker, and wonders whether one connection would do.

In Claude Managed Agents (beta), the program is a workflow and the workers are threads of a workflow run. The primary stream, `/v1/sessions/{session_id}/events/stream`, receives three things from a run:

- Each run thread's lifecycle events: `session.thread_created` (with `workflow_run_id`), `session.thread_status_running`, `session.thread_status_idle` and `session.thread_status_terminated`.
- The `workflow_run.*` run events.
- Tool calls that need the client, which the server cross-posts as it does for any child thread.

Approvals and progress therefore need only the primary stream. A run thread's prompt is different: that `agent.thread_message_received` event stays on the thread's own stream, so displaying it means reading that thread.